**Q: About to open my first pull request against anthropic-sdk-ruby. I couldn't try it with cloud credentials. What should the PR look like, and do I mention that gap?**

Mention it. The repository's CLAUDE.md asks authors to call out behaviour changes and anything left unverified, such as no mock server or no cloud credentials, rather than implying it passed. Keep to one logical change per PR, against the current default branch, with formatting-only churn in its own commit. A good description says what was wrong (a short before/after helps), what changed and what gives confidence: the failing-then-passing test, any manual verification, and what the sibling SDKs do when the change is visible on the wire.